**Who actually holds the API key at call time, Claude or something sitting in front of it? I'm sketching the flow for my team.**

Claude Tag holds it. A Claude Tag Bundle can store credentials for outside services, and your systems can manage them through the Claude Tag API, a beta for Claude Enterprise organizations only. At call time, Claude runs a command such as `curl` against a host like `billing.example.com` over HTTPS. Claude Tag allows that request and adds either the stored secret or an access token that it obtained with the secret.

Draw one more arrow on your sketch: the service's response goes back to Claude. Claude Tag never passes Claude the secret, but Claude reads what the service returns, so a service that repeats the secret in a response shows it to Claude.